**Who emits which span: your code, the SDK, or the API?**

*I thought Anthropic's servers produced every span whose name starts with `anthropic.`. Do I really need tracing in my app too?*

Some of those spans originate in your application. For Claude Managed Agents, the Anthropic SDK emits `anthropic.custom_tool_use` and the `CLIENT` span of each Sessions API request, and you get them only after setting up SDK tracing with OpenTelemetry. The Claude API emits the `SERVER` span of the same name beneath each client span. Client spans can nest under a span from your own code:

```text
POST /chat                              (your code)
  anthropic.sessions.events.send        (CLIENT, SDK)
    anthropic.sessions.events.send      (SERVER, API)
  anthropic.custom_tool_use list_issues (SDK)
```

Set up both SDK tracing and API tracing to see both sides in one trace.